When a Claude Tag bundle needs another domain, the operation is POST `/v1/organizations/claude_tag/bundles/{bundle_id}/domains`, and a successful call produces an `*anthropic.BetaClaudeTagBundleDomain`. Go code describes the request with `anthropic.BetaOrganizationClaudeTagBundleDomainNewParams` and passes the ID of the bundle, not of a domain, as the positional string. In the Anthropic Go SDK this is the beta method `New` on the `Bundles.Domains` resource.

```go
// params has type anthropic.BetaOrganizationClaudeTagBundleDomainNewParams
domain, err := client.Beta.Organization.ClaudeTag.Bundles.Domains.New(ctx, bundleID, params)
```